Signing credentials, meeting details, a participant role and host authorization are the four kinds of value that a Zoom Meeting SDK app on iOS is configured with. Six environment variables carry them: `ZOOM_SDK_KEY` and `ZOOM_SDK_SECRET` for signing, `ZOOM_MEETING_NUMBER` and `ZOOM_MEETING_PASSWORD` for the meeting, `ZOOM_ROLE` for the role and `ZOOM_ZAK` for the host. That list comes from the iOS Meeting SDK reference of the partner-built Zoom plugin, which Anthropic's GitHub repository anthropics/knowledge-work-plugins hosts.